The claude-for-legal written-consent skill from Anthropic includes a director conflict check in its Step 1 intake. Claude is told to ask whether any director has a material interest in the action being approved and, if so, to flag it. The skill does not treat a conflict as an automatic bar to signing. It says the conflicted director may still be able to sign, depending on state law and the nature of the conflict, but that the consent should disclose the conflict and the user should confirm.